An in-house lawyer at a Canadian software firm, Owen, is logging a tool that runs only on servers in Toronto but whose results affect applicants living in Norway and Spain. He is unsure whether it counts as connected to Europe. The ai-inventory skill, from the ai-governance-legal plugin in Anthropic's claude-for-legal repository, asks about this under the name "EU nexus", a required field stored as `eu_nexus`.

The skill's test has three parts. The system may be deployed in the EU/EEA, it may be offered to users in the EU/EEA, or it may be used to produce outputs that affect people in the EU/EEA. If any one of these is true, the skill says EU AI Act analysis applies. Owen's tool fails the first part but meets the third, and one match is enough.